**`resource.mount_path` on a Claude Managed Agents session**

`mount_path` tells you where an attached memory store is mounted inside the agent's environment. A memory store is a named container of text files that persists across sessions, part of the Claude Managed Agents public beta, whose API may change before general availability. In the Anthropic Python SDK, the session object returned by `client.beta.sessions.create(...)` has a `resources` list, and entries with type `memory_store` carry the path.

```python
# session_one was returned by client.beta.sessions.create(...)
for resource in session_one.resources:
    if resource.type == "memory_store":
        print(f"Mounted at {resource.mount_path}")
```